**I've run single agents with shell access for months. Does the fan-out in Claude's orchestration mode example change what I should think about before starting it?**

It does, because more than one agent is acting on your machine. Fan-out is the step in which the Workflow tool runs subtasks as parallel subagents, and each of those agents can execute model-written bash commands on the host with no sandbox. In the Python example, `MAX_CONCURRENT = 10` caps how many subagents run at the same time.

Before launching, look at both the directory and the wider environment, and start the script only if you are comfortable exposing them to several agents at once. If your plans go past local experimentation, add sandboxing before adapting the example.